**Q: I can't read `redacted_thinking` blocks anyway. Can I filter them out of the history before sending tool results to Claude Sonnet 5.5?**

No, keep them. When you pass tool results back through the Claude API with extended thinking, the conversation history must hold both normal `thinking` blocks and `redacted_thinking` blocks, even though redacted content is not human readable. Each `thinking` block also needs its `signature` preserved, since a block whose signature doesn't verify is rejected with a 400.

In the Python SDK, replaying the turn as received covers both block types:

```python
{"role": "assistant", "content": response.content}
```

Be aware that the API accepts a replayed turn with its thinking blocks left out, so no error warns you. Claude then continues without the reasoning it did before the tool call.